# Hands-free or push-to-talk: choosing how Claude listens in voice mode

Claude's voice mode, the beta feature for spoken conversations in the Claude apps, has two ways of taking in speech. The right one depends mostly on the surroundings.

| | Hands-free mode | Push-to-talk mode |
|---|---|---|
| Default | Yes | No |
| When Claude listens | Continuously | While you hold a button |
| How a turn ends | Claude responds to a natural pause | You release the button |
| Best setting | Quiet places | Noisy places |

**Stay with hands-free mode when the room is quiet.** There is nothing to hold down: you talk, and Claude answers once you finish a thought. Claude is designed to let natural pauses pass without cutting you off, so there is no need to rush. An occasional interruption is easy to fix without changing modes, because Claude stops and listens as soon as you begin speaking again.

**Move to push-to-talk mode when there is competing sound.** A busy street, a crowded room, or people talking nearby are typical cases. Switch as well whenever Claude has trouble telling your voice apart from background noise. Holding the button while you speak and letting go at the end puts you in control of when Claude listens, which makes this mode more reliable in difficult environments.

**Remember usage limits.** Voice conversations count toward the regular usage limits of your subscription plan.